**Code review: an unattended Claude Code job after upgrading to 2.1.302**

The script under review runs Claude Code with nobody watching, on a fresh install each night. Its author expects auto mode, the permission mode in which a safety classifier checks tool calls, and does not want fork subagents.

```bash
claude -p "Update the dependencies and run the tests"
```

**Comment 1: the permission mode is unset.** Claude Code 2.1.302 (October 16, 2026) made `claude -p` and Agent SDK sessions without a permission mode start in `default` mode in three situations: on third-party providers, with telemetry off, or on a fresh install. This job matches the third. Adding `--permission-mode auto` keeps auto mode.

**Comment 2: fork subagents are available here.** A fork subagent is one requested with `subagent_type: "fork"`. Release 2.1.302 enabled these by default in `claude -p`, the Agent SDK, the desktop app and VS Code, matching what the terminal already did. To opt out, set `CLAUDE_CODE_FORK_SUBAGENT=0`. Only `claude mcp serve` needs no such switch, because it never offers them.

**Revised script:**

```bash
export CLAUDE_CODE_FORK_SUBAGENT=0
claude -p --permission-mode auto "Update the dependencies and run the tests"
```

**Comment 3: consider usage limits.** If the job's environment enables unattended retry mode through `CLAUDE_CODE_RETRY_WATCHDOG`, a request may sit waiting at a usage limit. Version 2.1.301 (October 15, 2026) added `CLAUDE_CODE_RETRY_WATCHDOG_MAX_USAGE_LIMIT_WAIT_MS` for this case: with it, the request ends when the limit resets too far away, rather than waiting.